**Must stay on AWS, want fallback credit with a Mythos model. Options?**

You have one: Claude Mythos 5.1 on Amazon Bedrock. Fallback credit, the Messages API beta (`fallback-credit-2026-07-01`) that lowers the bill for retrying a refused request on another model, lists no Claude Mythos model on Amazon Bedrock (bedrock-runtime) or on Claude Platform on AWS. Claude Mythos 5.2 isn't listed on any of the three AWS platforms.

If another model family suits you, Claude Platform on AWS has the widest AWS list, with eight models in the beta: Claude Opus 5.6, Claude Opus 5.5, Claude Opus 5, Claude Sonnet 5.6, Claude Sonnet 5.5, Claude Fable 5.2, Claude Fable 5.1, and Claude Fable 5. Should you go with Amazon Bedrock, remember that the token there is bound to your caller identity.